**What comes back when I read the Claude Desktop configuration through the Admin API? I'd like to know the shape before I write a script.**

A GET to `https://api.anthropic.com/v1/organizations/desktop_config` returns one JSON document with six fields:

- `config`: the organization-wide configuration in the nested v2 bootstrap format. Stored header values show up as a placeholder instead of their real contents.
- `status`: either `active` or `disabled`.
- `group_settings`: an object whose `entries` list holds the per-group permission policies.
- `version`: an integer that goes up with every change.
- `checksum`: a digest of `config` and `group_settings` as returned.
- `updated_at`: the time of the last change.

If your script writes the document back, it must drop `version`, `checksum`, and `updated_at`, since a write that includes them returns `400`.